Order decides whether restoring instructions costs any reasoning once a conversation has been summarized. The safe sequence is summary block, kept turns, the new `user` turn, and then a `role: "system"` message with the restated instructions and tool changes (the latter only if the block lacks `tool_changes`). Inserting that system message ahead of the kept turns breaks their thinking. In Claude API on-demand compaction (beta `compact-2026-09-04`), this message is added on the first request adopting the `compaction` block, and it is left in the same position from then on.